So that an analytics agent searching for a concept finds a single governed answer, Anthropic's data team advises keeping fewer, more heavily governed logical models. Near-duplicate datasets get aggressively deprecated. Rollups and caches remain, since cost and performance still depend on them, but they are derived mechanically and never offered as alternative definitions. What they derive from is a small curated set with clear owners, ready to consume and easy to discover, which the team's June 3, 2026 article "How Anthropic enables self-service data analytics with Claude" calls canonical datasets.